The prefix `repo:your-org/your-repo:*` names both the owner and the repository, so a Workload Identity Federation (WIF) rule for the Claude API that uses it as `subject_prefix` matches GitHub Actions tokens from that one repository only. Other repositories in the organization do not match. Because the wildcard covers every event type from that repository, pair it with a `claims.ref` constraint.

```json
"match": {
  "subject_prefix": "repo:your-org/your-repo:*",
  "claims": { "ref": "refs/heads/main" }
}
```